An owner of a Team or Enterprise plan who wants to stop Claude from searching the web, whether in regular chats or in Claude Cowork tasks, can't rely on network egress permissions, since those don't cover the web search tool. The switch for web search is in Organization settings > Capabilities. Claude in Chrome, which egress permissions also leave uncovered, is disabled from a different page: Organization settings > Claude in Chrome.